A purchasing clerk notices that the metal she orders for a job is always more than the finished parts weigh, yet the quotes coming out of the front office price only the weight of the finished parts. She wonders how the difference should be accounted for.

The quote-build skill in Anthropic's Claude for Manufacturing plugin handles this on the material line of its cost buildup. Material is quantity × price, plus a scrap allowance. The allowance is there because a plant buys more material than the finished part needs: some of it is cut away and some is ruined. Like every line in the buildup, the material line states its assumption, so the allowance is visible. The skill's own example describes material as $6,100 at the price paid on PO-8841 in June, "plus 8% scrap allowance".